**Making a policy converge across sessions in openshell-policy**

For an agent's network policy to settle over many sessions, results have to outlast any single sandbox, and removed access must not come back. The openshell-policy reference in anthropics/claude-quickstarts keeps one `policy.yaml` per profile, records steps in a ledger, and generalizes session ids when it promotes grants. This process concerns network rules, because NVIDIA OpenShell by design lets nothing else change mid-session, and filesystem access is altered by editing `base.yaml` and signing again. The file that makes removals by `shrink` last is `revoked.txt`.